`path`, `size_bytes` and `error` are the optional fields of download entries in the Claude API's browser use tool (`browser_toolset_20260801`), and each belongs to a single entry type. `download_completed` may carry `path` and `size_bytes`, the latter a non-negative integer. `download_failed` may carry `error`, holding the reason if the browser provides one. `download_started` has no optional fields, only `download_id` and `url`. An entry in the `state_changes` array of a `browser_state` block may hold only the fields that its `type` declares. The line the API renders for Claude shows an optional value only when the application sent it.